A logistics analyst at a freight company keeps years of shipment records in an Oracle Database. She wants to know whether the Claude marketplace has a way to reach those records and run queries against them.

The listing that matches her question is OracleDB, a plugin in the Claude marketplace on claude.com. It carries the "Anthropic verified" label, and its description reads: "Connect, query, and interact with Oracle Databases and their data." Those three actions line up with what she needs. She has to connect to the database, query the shipment records, and interact with the data it holds.

To find it, she opens the plugin's page at https://claude.com/marketplace/plugins/oracledb. There she can check the name OracleDB, the Anthropic verified label, and the description before she installs it.